Anthropic's `k12-lesson-differentiation` skill has Claude draw any math figure that must be exact with a short Python script it writes and runs each time, not by hand in HTML. It uses matplotlib if the sandbox has it, since matplotlib writes both formats:

```python
fig.savefig("figure.svg")
fig.savefig("figure.png")
```

Otherwise it writes plain SVG from the standard library. The figure is sized in inches, with `figsize` or at 96 px per inch in SVG, so it prints at true size. A figure is drawn once and reused wherever it appears.